**`references/scverse_qc_guidelines.md`: when it is loaded**

`references/scverse_qc_guidelines.md` is a reference file that comes with the single-cell-rna-qc skill in the bio-research plugin of Anthropic's knowledge-work-plugins repository. It holds detailed quality control (QC) methodology, parameter rationale and troubleshooting guidance for single-cell RNA-seq data. The skill tells Claude to load the file in two situations: when users need a deeper understanding of the methodology, and when QC issues are being troubleshot.